**An old internal tool of ours talks to S3 over plain HTTP. Will it reach a customer-held EFS bucket? And what else is locked down?**

It will be refused. The `RequireTls` statement on a Claude Platform Enterprise Frontier Safeguards (EFS) S3 bucket denies `s3:*` to everyone whenever `aws:SecureTransport` is `false`.

The Terraform setup also sets `block_public_acls`, `block_public_policy`, `ignore_public_acls` and `restrict_public_buckets` to `true`, makes ownership `BucketOwnerEnforced`, and turns versioning to `Enabled`. Default encryption uses the KMS key created in the same apply:

```hcl
rule {
  bucket_key_enabled = true
  apply_server_side_encryption_by_default {
    sse_algorithm     = "aws:kms"
    kms_master_key_id = aws_kms_key.retention.arn
  }
}
```